A skill named `verify` has a special role in the commit guidance of Claude Code, Anthropic's agentic coding tool, as of version 2.1.286. When the project skills or the user skills include one with that name, Claude is told to run it right before committing. Two kinds of commit are excepted from the instruction: docs-only commits and tests-only commits.